Two retrieval scores moved after Amara, a data analyst at a software reseller, added a step in which Claude sorts search hits before answering. Her team lead asks her to explain why each one would change.

The Claude Cookbook guide "Retrieval augmented generation" (July 2, 2024) offered an explanation for both after adding the same step, called reranking. It attributed the gain in precision to using the reranker to reduce the number of documents shown to the LLM; its pipeline retrieves 20 candidates and keeps 3 by default. For MRR (Mean Reciprocal Rank), the guide was more cautious and said the metric was likely improved by asking Claude to rank the relevance of each document in order.

Those results came from a run with Claude 3 Haiku generating and Claude 3.5 Sonnet judging. Amara should expect different absolute values on current models.